**Q: My server logs show way more traffic than the Claude directory metrics do. Which one is wrong?**

Possibly neither, because they measure different things. The metrics in the Claude developer portal (in beta) count only traffic that comes from Claude: claude.ai, Claude Desktop, Claude Code and other Claude surfaces. When people connect to your MCP server from some other MCP client, Anthropic can't see that connection, so it isn't counted. The same goes for local servers running on a user's own machine. Your own logs can therefore record activity that never reaches the dashboard, and a gap between the two is expected if your server has users outside Claude.